**Handover note: keys, tokens and signatures in our Claude Managed Agents deployment**

You are taking over the release-notes agent next week. It touches secrets in four places, and each one belongs to a different Claude Managed Agents feature.

**1. GitHub access.** The agent reads two repositories through the `github_repository` resource, which supports mounting multiple repositories. That resource also supports token rotation, so look there when the GitHub token has to change.

**2. MCP server credentials.** Our issue tracker is reached through the MCP connector. The MCP server is declared on the agent, but its credential is not. Credentials sit in a vault and are injected at the session. The vault operations available to you are create, credential add, credential rotate, OAuth refresh and archive. A change to the tracker credential is therefore a vault task, while adding another MCP server is a change to the agent.

**3. Webhook signatures.** We registered a webhook endpoint for the agent's events. Webhooks in Claude Managed Agents involve both endpoint registration and HMAC signature verification, so keep the verification step in place whenever you edit the handler.

**4. The sandbox key.** We run a self-hosted sandbox, configured like this:

```
config: {type: self_hosted}
```

Self-hosted sandboxes use `ANTHROPIC_ENVIRONMENT_KEY`. Choosing this mode made us, the customer, the owner of key custody. The same choice gave us hardening, egress and trust boundaries, and all four now pass to you.